**The two levels below the default: `medium` and `low`**

`medium` effort on Claude Sonnet 5 reduces token usage and gives up some intelligence in return, which makes it a good fit for cost-sensitive use cases. `low` effort has a narrower role: it should be reserved for short, scoped tasks and for latency-sensitive workloads that are not intelligence-sensitive. Each is a value of the effort parameter, which tunes intelligence versus token spend and defaults to `high` on this model.